The Linked billing beta header on the Claude API has the value `user-profiles-billing-2026-10-01`. Linked billing lets customers link their organizations to your app so that you can bill requests to them, and its availability on the Claude API is beta. The header isn't required on every call. Only a request that sends `billing_policy` needs it, so requests that omit `billing_policy` don't have to include this header.